**Session Report plugin: the data comes from files on my own machine, correct?**

Correct. Session Report, a plugin in the Claude plugin marketplace on claude.com, builds its Claude Code usage report from local transcripts. The location it uses is this directory:

```
~/.claude/projects
```

The transcripts stored there are the input, and the output is an explorable HTML report of Claude Code session usage. From those local files the plugin reports on tokens, cache efficiency, subagents, skills, and the most expensive prompts. If you want to know which data the report is based on, `~/.claude/projects` is the place to look.